**Client-side resizing for Claude vision requests**

Client-side resizing is the practice of shrinking an image to the Claude model's limits in your application before the upload. Claude returns pixel positions in the image it processes, which is your image after any resize to the model's native resolution. When you perform that resize first, the file you hold and the image Claude processes are identical. Boxes and points then apply as returned, with no conversion step. It is the most reliable approach for OCR pipelines, form extraction, chart parsing and UI element location on the Claude API.